**Authentication methods for Claude Desktop on 3P with Claude Platform on AWS**

Four authentication methods connect Claude Desktop on 3P to Claude Platform on AWS, the Anthropic-operated Claude API billed through AWS:

- **AWS sign-in**: each person signs in as themselves, with no AWS tools on the device. You provide IAM Identity Center details.
- **AWS profile**: suits developers who already use the AWS CLI. You provide a named profile on each device.
- **API key**: for trying the connection. Everyone shares one long-lived key in the configuration, so requests aren't tied to individuals.
- **Helper script**: a script on each device prints the key, for cases where the configuration can't store one.